A meal-planning app worked well with a single tester. After a second person signed up, she was offered recipes based on the first tester's saved preferences. The developer had copied a sample backend and pointed every account at the same folder.

The app uses the Claude API memory tool, which lets Claude keep files in a `/memories` directory across sessions. The tool is client-side, so storage is controlled by the developer's code, and its reference implementations have no built-in access control.

A multi-user system needs two additions, both made in the tool handlers, the code that carries out commands such as `view` and `create`. The first is per-user memory directories, so each account has its own files. The second is authentication, so the handler knows whose directory a command should reach.